Two engineers at a port-logistics firm disagree. One says deleting old container-manifest results is the same act wherever it happens; the other insists that location matters for their Claude API agent. On models that run the preserved-thinking check, the second engineer is right. The check compares the conversation as the client sent it. When the firm's own code removes a manifest before sending, the sent conversation differs, so the trim counts as an edit, and rewriting earlier turns invalidates later thinking blocks. When the platform does the trimming, through context editing (clearing old tool uses or thinking) or compaction (summarizing and continuing), the sent conversation is unchanged and no edit is counted. The firm should therefore send history untouched and clear on the server. The Preserved thinking page of the docs says which models run the check.